**Utility pod stuck `Pending` in a Binder Gauntlet cluster run**

The utility pod in Binder Gauntlet's Kubernetes setup (anthropics/life-sciences) is a small pod that mounts the work volume and sleeps, giving `kubectl cp` and `kubectl exec` somewhere to land. If it is `Pending` with a volume event, the cluster troubleshooting table gives two likely causes: the storage class does not support the access mode requested, or a ReadWriteOnce volume is attached to another node. Running `describe pvc` and `describe pod` shows which one applies.